How does a reporting integration announce itself when it requests Claude Code metrics? It can send a value such as `YourApp/1.0.0 (https://example.com)`, where `YourApp` is the app name, `1.0.0` is the version and the parentheses hold the URL. Doing so helps Anthropic understand usage patterns. Integrations built on the Claude Code Analytics API are encouraged to put this value in the `User-Agent` header.

```text
User-Agent: YourApp/1.0.0 (https://example.com)
```